**App review and connector review don't run side by side after an edit**

*Q: My understanding is that OAuth app reviews and connector reviews are separate queues, so editing the app can't touch my open Continue with Claude request. Correct?*

A: No, the two are linked. In sign-up from your connector (the **Continue with Claude** dialog box, part of the Sign in with Claude beta), a change to the OAuth app that starts a review of the app cancels any open connector review request. The connectors in that request return to the status **Test link only** or **Not approved**. The trigger is a change that starts an app review. After such a cancellation, wait for the app's review to end, and then request the connector review again.